Replaying old activity fools a music licensing assistant's client: it spots a pause from the previous conversation turn, announces "finished" and exits before the new question is handled.

The reference Python loop for Claude Managed Agents keeps a `done` flag that later events can undo:

```python
case "session.status_idle":
    done = event.stop_reason.type != "requires_action"
    if done:
        calls.clear()
case "session.status_running" | "user.message" | "user.define_outcome":
    done = False
case "session.status_terminated" | "session.deleted":
    calls.clear()
```

A turn counts as over only on `session.status_idle` with a stop reason other than `requires_action`. A running status, a new user message or a defined outcome resets the flag. Pending calls, held in `calls`, are emptied when the turn finishes and when the session is terminated or deleted. Send the `user.message` before starting the loop, since it exits at once if the last turn in the history is over.